**When Claude creates todos**

Todos, the items on Claude's written task list in a Claude Agent SDK session, get created for most multi-step work. Typical triggers are complex tasks that need three or more distinct actions, task lists where the user mentions multiple items, longer operations that benefit from progress tracking, and explicit requests for todo organization. Claude may skip them for very short or single-step requests. The session must have the task-tracking tools, which come by default on Claude Opus 4.7, Claude Sonnet 4.6, Claude Haiku 4.5 and earlier models and require an opt-in elsewhere.